Dmitri's script posts a message to his team's chat whenever his company's Claude support contact setup changes. It watches only `support_contact_mode`, the routing mode entry, and last week it stayed silent when a colleague edited which groups are designated.

The Compliance API activity feed (`GET /v1/compliance/activities`) has two more support contact update types inside `claude_organization_settings_updated` activities. `support_contact_always_include_admins_owners` covers the always-include-admins-owners setting, and its `current_value` and `previous_value` are booleans. `support_contact_designated_groups` covers the designated groups setting, and its values are arrays of strings. Either can be null. In Python he matches all three:

```python
SUPPORT_TYPES = {
    "support_contact_mode",
    "support_contact_always_include_admins_owners",
    "support_contact_designated_groups",
}
hits = [u for u in activity["updates"] if u.get("type") in SUPPORT_TYPES]
```

Here `activity` is one parsed item from the response's `data` array.